Yuki keeps two terminal sessions open on her Linux laptop, one for an API and one for its web client, and copies notes between them by hand. She would also like to include a session on her build server. Her company uses Amazon Bedrock.

Claude Code cross-session messaging suits the laptop part. It is available on every provider, but on each one other than a Claude subscription it is limited to the same machine. That limit covers the Anthropic Console, Amazon Bedrock, Claude Platform on AWS, both Google Cloud offerings, and Microsoft Foundry. On Bedrock, Yuki's two laptop sessions qualify and the build server doesn't. On macOS and Linux, including Linux inside WSL 2, the feature requires Claude Code v2.1.224 or later, while native Windows has its own requirement. In sessions where it is enabled, `/list-agents` (alias `/peers`) becomes available.